Running copies of the same two containers on several hosts is how you gain availability for an MCP tunnel on Claude Platform, a research preview feature. One container is cloudflared, the connector that dials out of your network, and the other is Anthropic's proxy, which routes requests to your MCP servers. The pair attaches to exactly one tunnel. Its canonical name is the tunnel stack, though you may also see it called "your deployment", "the tunnel deployment", "the MCP tunnel stack" or just "the stack".